**Q: Where does the process behind Claude Code's background sessions write its log, and can I watch it live?**

That process is the background-session supervisor, which hosts background sessions. Its log file is `~/.claude/daemon.log`. To follow the file, run:

```bash
claude daemon logs
```

New lines print as they arrive, and the command keeps going until you press `Ctrl+C`.

A related command runs the supervisor itself in the foreground of your terminal and prints its log there:

```bash
claude daemon run
```

The distinction is what each one starts: `claude daemon logs` only follows the log file, whereas `claude daemon run` runs the supervisor in the terminal you typed it in.